A reimagine modernization, a greenfield rebuild with modified behavior, is the hardest case for a certificate (the conditions every change must meet), according to Anthropic's guide "How to prepare for AI-driven code modernization projects." Its certificate is anchored in a behavioral spec, which is less objective than an existing system to diff against. More model judgment is involved, so outcomes can be more variable. The certificate leans on tests written from the spec, independent adversarial reviews by Claude that check each change against the spec, and differential checks where old behavior is kept. Teams should expect to revise it as the spec is clarified.